Kwame maintains a research assistant with very long conversations that use compaction on the Claude Messages API. His tracing dashboard sums input and output tokens, and he suspects that the compaction work is missing from the sum.

He is right. On the OpenTelemetry span `anthropic.messages.create`, which the Claude API and the Anthropic SDK emit for a Messages request, compaction tokens have their own attributes:

- `anthropic.usage.compaction.input_tokens`: the input tokens of the request's compactions, including cache reads and writes.
- `anthropic.usage.compaction.output_tokens`: the output tokens of the request's compactions.

These counts are not part of `gen_ai.usage.input_tokens` or `gen_ai.usage.output_tokens`. Kwame adds separate dashboard series for them. His queries also have to tolerate missing values, because both attributes are absent when the request has no compaction.